Akil — New York City, the plugin that brings NYC public records into Claude, is free to connect. Its marketplace listing states that no credit card is required and that a paid Akil plan is not needed either. One condition sits on the Claude side: Claude may have its own plan or workspace requirements.